A Claude for Government member whose administrators allow skill creation has several ways to add a skill (reusable instructions for Claude) in Claude Desktop. In the middle of a task, the member can ask Claude to save the workflow as a skill. To write one by hand, the member goes to **Plugins > Skills**, clicks **Add** and picks **Create a plugin**. To bring in an existing skill file, the choice after **Add** is **Upload plugin**. Before version 19.39161.0, the two choices read **Create a skill** and **Upload skill**.